Knowing when an agent has finished works differently before and after a migration. In a hand-written Messages API loop, your code makes the decision, as in this Python check on the latest response:

```python
if response.stop_reason == "end_turn":
    break
```

In the Claude Managed Agents beta, the session reports it. Once the agent has no further work, the event that arrives has the type `session.status_idle`.